The platform availability check comes before sizing in a Claude API cost optimization. It removes every cost lever that the target platform does not support. Availability on Anthropic's first-party API should not be assumed to carry over to Bedrock, Vertex, Foundry, Claude Platform on AWS, or Claude Models on Google Cloud (Anthropic managed). A lever that cannot ship on the user's platform is not worth ranking, so it is listed under "skipped" together with the availability reason.